A custom line of text above the message box in Claude Desktop on 3P comes from a program of the administrator's choosing. Claude executes it locally under the signed-in user's account and displays the first line it prints. Runs are triggered by a session opening, a turn finishing or its result arriving, the app regaining focus, or a change of model. The setting is the `sessionStatusLine` object key, called "Status line" in the app; it arrived in version 4.4212.0 and stays off until configured.